`read:compliance_activities`, `read:compliance_user_data`, `delete:compliance_user_data`, and `read:compliance_org_data` are the four scopes available to a Compliance Access Key, the key type that Claude Enterprise organizations create for the Compliance API. You select one or more of them while creating the key. In order, they cover the Activity Feed, reads of user content and user information, deletion of user content, and reads of organization metadata and settings. Choose the smallest set that the integration needs.